Jin, a backend engineer and Admin of his startup's Claude Console organization, wants the team to log in with company accounts. A friend told him to prove ownership of the company domain first, but he can't find the settings page anywhere in Console.

The step he is after is domain verification for single sign-on (SSO), and its location depends on the product. In Claude, for Team and Enterprise plans, it sits in the **Organization and access** settings at claude.ai/admin-settings/organization. In Console, it sits in the **Identity and access** settings at platform.claude.com/settings/identity.

The Console page has a condition attached: it appears only if the organization has worked with Sales to enable SSO or has completed a merge proposal. Jin's startup has done neither, which explains the missing page, so he contacts Sales about enabling SSO.